Claude in Chrome, a browser extension with a side panel for talking to Claude, spreads its conversations across three Compliance API locations. Classic side panel conversations and scheduled shortcuts run on the user's machine and come from the local session endpoints as `claude_in_chrome`. Side panel Cowork sessions in the cloud come from the remote session endpoints as `cowork_remote`. Side panel chats in the unified Claude experience come from the chat endpoints. A Claude Enterprise organization can have several kinds and should export all three.